**First-week orientation: what you leave behind when you attest in claude.ai**

Welcome to the administrator rota. One of your duties is attesting to security controls on the Security posture page in claude.ai, so here is what gets recorded when you do.

Attesting means stating where our organization stands on a control. You have three values to work with: Completed, Accepted risk, and Failed.

Your chosen value is one of the attestation's *fields*. The others say which control you attested to, when you did it, what end date applies if there is one, and which account you used. Some controls are automatic or information-only. For those, the fields sometimes include a copy of the control's current value, captured at the moment you attest.

The page can also put a question to you. Whatever you write in reply is saved as the attestation's *comment*, the second of its two parts. You will not always see a question: an organization that cannot save comments gets no comment box, and the page requests no answer.

Think of each control as having one slot, because what Anthropic stores is the control's latest attestation. Suppose a colleague marked a control Failed last month and you mark it Completed today. Provided the page does not refuse your save, your fields take the place of your colleague's. The earlier comment is less predictable, since attesting again can keep it, replace it, or delete it.